The other side's submission raises nine issues, and an advocate preparing tomorrow's rebuttal is tempted to answer all nine. The brief-section-drafter skill of the litigation-legal plugin, in Anthropic's claude-for-legal repository, advises against it. It treats oral advocacy (rebuttal, closing, argument) as strategic: pick the 3-4 points that matter most, concede or ignore the weak ones, and lead with the strongest. According to the skill, a tribunal remembers the first two minutes and the last two, and being "too thorough" in oral advocacy reads as unfocused. When the work responds to a multi-issue submission like this one, the skill has Claude tell the user which issues it would press and which it would let go. The skill describes that as drafting the strategy and not just the words.